**The error envelope after an MCP Inspector threshold breach**

The error envelope is what the MCP Inspector writes to stderr when a load run breaches a threshold. It comes after the full summary, which always prints first, and the process exits `10`. If more than one threshold was breached, the message lists all of them, while `code` names only the first in a fixed order: error rate, p50, p95, p99, then throughput.